The `_MS` suffix on a Claude Code self-hosted runner environment variable means its value is in milliseconds, always, even when the paired flag takes minutes or seconds. These two settings are equivalent:

```bash
--exit-if-unused-min 10
SELF_HOSTED_RUNNER_IDLE_SHUTDOWN_MS=600000
```

Copying a flag's number into the variable is therefore a mistake. The Helm value `SELF_HOSTED_RUNNER_STARTUP_TIMEOUT_MS: "15"` sets 15 milliseconds, which is not the 15-minute default. Most runner flags have a matching variable, and the flag wins when both are set. The runner executes cloud sessions in self-hosted environments, a public beta on Team and Enterprise plans.